**Q: I need Claude working with Google Drive files, plus a service Claude has no built-in support for. What do I use?**

Use Model Context Protocol (MCP) servers, which give Claude access to external systems, services and platforms. Both needs appear in Anthropic's article "Extending Claude's capabilities with skills and MCP servers," dated December 19, 2025. It recommends MCP for file operations, specifically reading from and writing to Google Drive and accessing local filesystems. It also recommends MCP for API integrations, meaning connections to services that don't have native Claude support. These are access problems, which is why they fall to MCP. A skill, which holds instructions on how to do a task, addresses what Claude should do with the files or the service afterward.